# Questions and answers: linking markup to script in build-dashboard

The `/build-dashboard` skill in the data plugin of Anthropic's knowledge-work-plugins repository generates a single HTML file in which JavaScript finds page elements by id.

**What does a KPI card contain?**
A KPI card, the panel for one headline number, is a `div.kpi-card` with a `kpi-label` div, a `kpi-value` div and a `kpi-change` div. The template gives ids to the last two, `kpi-revenue` and `kpi-revenue-change`.

**Why must the second id end in `-change`?**
The skill's `renderKPI` function receives only the value's id and derives the other one from it:

```javascript
const el = document.getElementById(elementId);
const changeEl = document.getElementById(elementId + '-change');
```

**What does the script alter on the change element?**
It sets both the text and the class, provided that a nonzero previous value was supplied. The text is the percentage change to one decimal, followed by "% vs prior period" and preceded by `+` when the change is zero or greater. The class becomes `kpi-change positive` in that case and `kpi-change negative` otherwise.

**How is a chart marked up?**
A `div.chart-container` wraps an `h3.chart-title` and a `<canvas>` that has an id, such as `<canvas id="revenue-chart"></canvas>` under the title "Monthly Revenue Trend".

**How do the chart functions reach the canvas?**
`createLineChart` and `createBarChart` take the canvas id as their first argument, `canvasId`, and open with the same line:

```javascript
const ctx = document.getElementById(canvasId).getContext('2d');
```

Each then returns `new Chart(ctx, {...})`, the Chart.js object built on that drawing context.